Two consecutive Claude API calls for the same customer can end up on different bills, the first on the customer's Claude organization and the second on yours. Linking a customer doesn't fix the payer, since you decide on every request which of you is charged. The exception is an organization that Anthropic has limited to billing customers, which always has to charge the customer. This per-request choice is part of Linked billing, the beta feature built on Claude Platform OAuth.